Someone on a veterinary clinic chain's IT team pastes a block of deployment settings into a company-wide chat channel while asking for help. The block includes the connect token for the MCP tunnel that lets Claude Enterprise reach the clinics' appointment servers. The engineer suggests deleting the message and dealing with it after the weekend.

Waiting leaves the tunnel exposed. A connect token is the credential that a cluster or host uses to connect to the tunnel, and anyone who copies it could take requests that were meant for the chain's MCP servers. Deleting the message doesn't take the token back from someone who already copied it. The access is cut off on the tunnel's page in claude.ai, where an Owner starts right away by revoking the token. An Owner or Primary Owner opens that page from **Organization settings > Tunnels**.